**Can I pull only the memory changes from a given time window? And if a version lands exactly on my boundary timestamp, is it in or out? This is Managed Agents on Bedrock.**

It is in. The beta List Memory Versions endpoint on Amazon Bedrock has two date-time query parameters, and both are inclusive. `created_at[gte]` keeps versions created at or after the time you give, and `created_at[lte]` keeps versions created at or before it. Each is optional. This request covers a window of one day:

```
GET /anthropic/v1/memory_stores/{memory_store_id}/memory_versions?created_at[gte]=2026-03-15T00:00:00Z&created_at[lte]=2026-03-16T00:00:00Z
```

If you query back-to-back windows that share a boundary, a version written at exactly that instant matches both of them.